**I've reread my Agent Skill's folder tree several times and it seems perfectly logical. Is reviewing it myself enough before I share it?**

A read-through isn't the test. Claude reaches a Skill's files by navigating its directory like a filesystem, opening `SKILL.md` (the main instruction file) and the other files on demand, so you should test file access patterns directly: send real requests and verify that Claude can navigate the structure.

Watch what happens during those requests. Files read in an order you didn't anticipate might mean the structure is less intuitive than you thought. A reference that isn't followed might need a more explicit or prominent link. A bundled file that's never accessed might be unnecessary or poorly signaled in the main instructions.